**I think I hit a bug in the Anthropic SDK for Rust, and I also have a general question for the maintainers. Where do those go, and what should the bug report contain?**

Both belong in a GitHub issue. The contributing guide for anthropics/anthropic-sdk-rust gives the same direction for reporting issues and for asking questions: open an issue on GitHub. For the bug, the guide names five things to include. Give the steps that reproduce the problem, then state what you expected to happen and what actually happened. Add details about your environment, and include any logs or error messages that are relevant. That list applies specifically to bug reports; for a question, the guide asks only that you open the issue.